Long generations sometimes run into the server timeout or the `max_tokens` limit before Claude has finished. A developer who wants such a turn to continue from the pause can opt in, request by request, to a beta that returns the complete blocks in `content` and, when resuming is possible, a token in `stop_details.resumption`. That beta is Resumable Messages, with the header `resumption-2026-10-08`. It is offered on the Claude API, Claude Platform on AWS, Microsoft Foundry, Claude Models on Google Cloud (Anthropic managed and Google managed) and Amazon Bedrock. Bedrock excludes AWS GovCloud, and `bedrock-runtime` supports InvokeModel but not Converse.